A client assertion is a short-lived JWT that a developer's identity provider issues to the back end of a Linked billing app. Linked billing is in beta on Claude Platform. The back end sends the assertion with a request to `auth.claude.com`, Anthropic's authorization server, to prove that the request comes from the app. This is the app's client authentication.